**`docker run` for the MCP Inspector with an encrypted secret store**

This `docker run` command starts the MCP Inspector with secrets that persist and are encrypted:

```bash
docker run --rm -p 127.0.0.1:6274:6274 \
  -v mcp-inspector-data:/home/node/.mcp-inspector \
  -v "$HOME/.config/mcp-inspector/secret-key:/run/secrets/mcp_inspector_secret_key:ro" \
  -e MCP_INSPECTOR_SECRET_KEY_FILE=/run/secrets/mcp_inspector_secret_key \
  ghcr.io/modelcontextprotocol/inspector
```

The first `-v` keeps the server list, OAuth state and secrets in a named volume. The second mounts an existing key file read-only, and `MCP_INSPECTOR_SECRET_KEY_FILE` tells the Inspector where that file is. The port is published on loopback only.